Claude Fable 5.1, advising a Claude Opus 5.5 executor on Anthropic's internal agentic-coding benchmark, did not answer every request. The executor, which is the model performing the task, requested 1.39 consultations per attempt and received 1.35. Two kinds of failure were treated differently in the results. The 279 attempts in which the advisor was turned away under load were re-run, while attempts whose consults timed out were kept.